**How to prepare for calling the Claude Tag API**

The Claude Tag API is a set of Anthropic endpoints, in beta, that let a Claude Enterprise organization read and change Claude Tag settings on Slack channels and workspaces from its own systems. Four things need to be in place before a first call.

**Step 1: Check the organization type.** The beta is for Claude Enterprise. Claude Console organizations could not use the API as of its announcement on October 23, 2026.

**Step 2: Have the Primary Owner create a key.** The credential is an Admin API key, and it is created in claude.ai by the organization's Primary Owner. An admin who is writing the integration but does not hold that role needs to ask the Primary Owner for the key.

**Step 3: Choose a scope.** A scope is the permission attached to the key. For Claude Tag, the key is created with one of these:

```
read:claude_tag
write:claude_tag
```

The two names mirror the two things the endpoints do, which are reading settings and changing them.

**Step 4: Use the right path and header.** The Claude Tag endpoints sit under this path:

```
/v1/organizations/claude_tag/
```

While in beta, they are used with this header:

```
experimental-claude-tag-2026-10-21
```

The date inside the header, 2026-10-21, is part of the identifier and is two days earlier than the announcement date, so it should be copied exactly as written.